**Q: Before I read through Zoom's Unsplash chatbot code: am I right that it's supposed to demonstrate handling rate limits, among other things?**

Yes. The Team Chat samples reference in the Zoom plugin (in Anthropic's knowledge-work-plugins repository) lists API rate limiting handling first among four best practices for unsplash-chatbot, Zoom's image search bot built on the Unsplash API. The other three are error handling for external APIs, database connection pooling, and user data privacy. Two of the four concern calls to an outside service, which fits the reference's recommendation of this sample for external API integration patterns. Connection pooling relates to its database layer, which uses SQLite or PostgreSQL.